**Trades, money and approvals in Claude for Financial Advisors**

Anthropic's Claude for Financial Advisors page sets two limits on what Claude does in an advisory practice. Claude does not place trades, and it does not move money. The page also describes how written work is handled: notes, emails and updates to the CRM (the firm's customer relationship management system) are drafted and then held until the advisor approves them.